The developer of a real-estate listing tool wrote a handler for "picture too big" failures, expecting the Claude API to refuse large room photos. The handler almost never fires, and she wonders why.

By default, Claude shrinks an oversized image to fit the model's limits instead of refusing it. That tolerance ends at the API's request limits, such as the hard limit of 8,000 px on the longest side. Past those limits, the request fails with a validation error. Images returned in a `tool_result` to the computer use and browser use toolsets are never shrunk automatically either.

If she wants a failure whenever a photo would be resized, she opts in on that image block in the Messages request. The API then answers with a 400 `invalid_request_error`.

```json
{
  "type": "image",
  "source": { "type": "base64", "media_type": "image/png", "data": "..." },
  "transformations": { "oversized_image": "error" }
}
```